**Q: The Scholar Sidekick page cites a study on fake references. How common are they supposed to be?**

The Claude marketplace listing for the Scholar Sidekick plugin cites Topaz et al. (Lancet 2026). According to the listing, that study found that 1 in 277 biomedical papers in early 2026 contained at least one fabricated reference.

The figure has three qualifiers. It counts papers and not individual references, it covers biomedical papers, and it refers to early 2026. The listing gives the number as background for its `verifyCitation` tool, which cross-checks a cited title against the record resolved at the cited identifier in order to detect the AI-driven fabrication pattern that Topaz et al. documented.